# Troubleshooting: EFS deliveries and project links on Amazon Bedrock

These checks are for platforms that serve Claude to their own end customers through Amazon Bedrock with Enterprise Frontier Safeguards (EFS), which keeps retained prompts and responses in customer-controlled storage: an S3 bucket and a KMS key.

## AWS accepted the bucket, but deliveries fail

Look for an Object Lock default retention on the bucket, and for a bucket policy that denies uploads lacking an encryption header. Neither may be set on an EFS bucket. AWS takes a bucket configured that way, and deliveries to it then fail.

## Unsure which account ID goes in the policies

Open both the bucket policy and the key policy. In each, `aws:SourceAccount` should name the platform's AWS account ID. The end customer's account ID is the wrong value.

## The project is not yet linked to its user profile

A user profile identifies the end customer to Anthropic, and each end customer's Bedrock project is linked to one through `POST /v1/user_profiles/{profile_id}/providers/aws/bedrock_workspaces`. Check these points:

* **Credential:** it must belong to an Organization Admin.
* **Beta header:** send `anthropic-beta: user-profiles-bedrock-workspaces-2026-10-21`.
* **`workspace_arn`:** use the project's ARN exactly as AWS returned it.
* **`application_token`:** this must be a new token obtained for the project, and it lasts about an hour.

The token is the `applicationToken` in the response to this command:

```bash
aws bedrock start-trusted-access-program-project-application \
  --program-identifier anthropic-efs \
  --project-identifier "$PROJECT_ID" \
  --region us-east-1
```

The link has succeeded when the response carries an ID beginning with `bewo_`.